A Go or C# developer turning on Enterprise Frontier Safeguards (EFS) for an existing Claude Platform workspace makes one Admin API request, in which the bucket is attached and Anthropic Human Review is switched off. Two storage fields in it must carry the identical bucket. In those two languages they read `SafeguardsStorage` and `TranscriptsStorage`, while Java and PHP code writes `safeguardsStorage` and `transcriptsStorage`. The underlying Admin API fields are `safeguards_storage` and `transcripts_storage`.